**Body type, version and credential for a new Workspace on Anthropic-managed Google Cloud**

Three pieces of information travel as headers when the sample curl command creates a Workspace on Google Cloud (Anthropic managed). The format of the body is declared with `Content-Type: application/json`. The version value is given as `anthropic-version: 2026-10-21`. The caller's credential, a Google Cloud access token, goes into `Authorization: Bearer $(gcloud auth application-default print-access-token)`. The sample includes no other header. The operation that receives them is Create Workspace in the Claude API, whose path ends in `/v1/organizations/workspaces`.